**Q: My Linux Zoom Meeting SDK bot serves international meetings with high latency. I assume I should shorten the reconnect delay so it gets back in quicker?**

The advice runs the other way. According to the Linux Meeting SDK bot guide in the partner-built Zoom plugin (`anthropics/knowledge-work-plugins`), `reconnect_base_delay_ms`, the initial wait before reconnecting after a mid-meeting disconnect, should be increased when network latency is high, as on international links. You decrease it on a local, low-latency network. Its default is 2000 ms. The related setting `reconnect_max_attempts` (default 3) follows different criteria: increase it for unstable networks or critical meetings, and decrease it for batch processing or cost-sensitive workloads.